**The history-editing 400 and account age on Bedrock and Vertex**

The history-editing 400 ("The block is bound to a different conversation") rejects thinking blocks produced before the system prompt, tools or an earlier message changed. On some models, such as Claude Opus 5.5 and Claude Fable 5.1, it is only possible, not guaranteed, when `prefix_mismatch_behavior` (the beta setting for handling such blocks) is unset. On Bedrock and Vertex, that possible 400 applies to accounts and projects that first used Claude there on or after August 31, 2026. Earlier ones might or might not get it, so age doesn't rule the error out. Every account needs the same fix.